**`tabs`, `active`, and `tab_opened` consistency**

`tabs` is the inventory in a `browser_state` block of the browser use tool (`browser_toolset_20260801`). When it isn't empty, exactly one entry has `active: true` and no `tab_id` repeats. Each `tab_opened` state change refers to a listed `tab_id`. Violations, and fields over their limits, cause `invalid_request_error` from the Claude API.

```json
{
  "type": "browser_state",
  "tabs": [
    { "tab_id": "tab-1", "title": "Documentation", "url": "https://example.com/docs", "active": true },
    { "tab_id": "tab-2", "title": "Pricing", "url": "https://example.com/pricing" }
  ],
  "state_changes": [{ "type": "tab_opened", "tab_id": "tab-2" }]
}
```